**Finding which plugin a Claude Code command depends on**

To work out which built-in plugin an unavailable command needs, a Claude Code user can read the message that the command produces. Since release 2.1.333, if that plugin is switched off or isn't running, the name in the message matches the entry in the `/plugin` list. A related adjustment in the same release narrowed the attribution on command answers, so that the plugin that wrote an answer is the only one named.